Two layers of checks apply in Claude Code when a settings file itself holds a plugin entry with a header-generating command. The first is whatever that file would demand of a command on a marketplace `url` source: workspace trust for a project's settings, or approval of delivered server-managed settings where Claude Code asks for it. The second is the normal acceptance flow on every install or update, for instance the prompt in the plugin's own `/plugin` view. Both govern the `headersHelper` of an inline plugin entry.